Resources and skills each get a matching pair of tools in one Claude plugin for portfolio monitoring and reporting data. For resources the tools are `resources_list` and `resources_read`; for skills they are `skills_list` and `skills_read`. These four appear in the tool list of the Lumonic plugin, which the Claude marketplace lists as a way to analyze portfolio data and reporting in Claude.